To learn whether Claude Desktop on Windows connected to an SSH host with its built-in client or with OpenSSH, look for two log strings: `[SSH2Connection] Connected to` for the built-in client and `master ready for` for the OpenSSH client. Trust whichever comes later if a single connection logs both. The line containing `this connection attempt uses` explains the choice, and an ending of `host_kept`, for instance, indicates a host already in use. These lines are in `ssh.log` in the logs directory.